# What decides which members Claude is offered? A TypeScript explainer

A driver for the beta browser toolset in the Anthropic TypeScript SDK extends `BetaAbstractBrowserToolset20260801` and overrides members, the methods for individual browser actions. Three things about the class affect what the API is told.

**Implementation.** Members that the subclass leaves out are sent as disabled. A call to one of them doesn't end the run, since the SDK returns an error and continues.

**Form and spelling.** The SDK looks for members on the prototype, so write methods, not arrow-function fields. The member named `type` is spelled `type_` in TypeScript.

**An `execute` override.** Adding hooks changes the first rule. `MyBrowser` below is a driver with only a few members, and `backend` is the object it controls:

```typescript
import type { BetaToolsetCallContext } from "@anthropic-ai/sdk/helpers/beta/toolsets";
import type {
  BetaBrowserMemberInput,
  BetaBrowserMemberName
} from "@anthropic-ai/sdk/resources/beta";

class LoggedBrowser extends MyBrowser {
  protected override async execute(
    ctx: BetaToolsetCallContext,
    name: BetaBrowserMemberName,
    input: BetaBrowserMemberInput
  ) {
    console.log(name);
    return super.execute(ctx, name, input);
  }
}

const browser = new LoggedBrowser(backend, {
  configs: { find: { enabled: false } }
});
```

With `execute` overridden, the SDK counts every member as implemented, and Claude is offered each one that is on by default. List each member the driver can't serve in `configs` as disabled, as shown for `find`. The SDK refuses a call to a disabled member before your code runs.

If you later implement `find`, remove that entry and return a string. `find` belongs with `read_page`, `get_page_text`, `read_console`, `read_network` and `javascript_exec`, whose strings Claude reads directly, with `(empty)` standing in for an empty one.